**Q: Suppose I remove a vault with `ant apply --prune` and add the file back later. Do the credentials return?**

No. Removing a vault with `--prune` archives it, and archiving purges its secrets.

The Anthropic CLI's `ant apply` (`ant` 2.18.0 or later) manages a Claude Managed Agents vault as a container only. The vault file creates and renames the vault, and it holds `display_name` plus optional metadata, never a credential. Credentials are added separately, with `ant beta:vaults:credentials create` or an SDK, and `ant apply` never reads or diffs them. Your repo files therefore contain nothing that could restore purged secrets. A coding agent should never add `--prune` on its own.